`ToolsetUsageError` signals a mistake in your own code or options when you use the beta computer toolset (`computer_toolset_20260801`) in the Anthropic Python SDK. It propagates and stops the run. This sets it apart from `ToolError`, the exception a desktop tool raises to report a failure, whose text the model reads while the run continues.